**Q: We're porting to Go with the Claude Code Migration Kit. Typechecking is cheap for us, so I believe we can check each unit as we translate instead of waiting for a big batch compile. Right?**

Yes. When the target language's typecheck is cheap, with TypeScript and Go as the kit's examples, Step 4 (Compile) dissolves into Step 3 (Translate everything). The typechecker then runs inside every unit's loop instead of being batched. The kit states the underlying rule as "every referee has a price, and the price decides its position in the loop," a referee here being a check that grades the work. To make the switch, you edit the already installed `.claude/settings.json` at the gate and remove the typecheck denies.